**Q: When I destroy a per-workspace resource in the Anthropic Terraform provider, is that access always gone from the workspace? Any gotchas?**

Two, both worth checking.

Destroying `anthropic_workspace_service_account` normally removes the service account from the workspace. In the organization's default workspace, though, destroy only sets the account's role back to `workspace_user`, so the account remains there.

Destroying `anthropic_federation_rule_workspace` normally disables the federation rule in that workspace. If the rule has `applies_to_all_workspaces` set to `true`, it stays enabled there anyway.

Before relying on a destroy to cut off access, confirm whether the workspace is the default one and how the rule's `applies_to_all_workspaces` is set.